Before writing any code, a pipeline engineer at an animation studio sketches a state diagram for the security settings that get checked by machine. She draws three boxes for human sign-offs and wonders how to tell them apart.

One box is enough. The Claude Compliance API's Security posture endpoint, `GET /v1/compliance/organizations/{organization_id}/security_posture`, returns an entry per control, and a sign-off is called an attestation. On an automatic control, whose result comes from a check, every attestation that appears in the `attestation` field is an accepted risk.

If the check fails and that accepted risk is in effect, the entry has `status` `failed_check_accepted_risk` and `rating` `passed`, and the Security posture page shows Passed. While the check passes on the accepted value, `attestation` is `null`. Completed and Failed attestations on automatic controls are never shown, so her parser needs no branch for them.